**Raw reference files in the fraud-detection skill**

The raw reference files of the fraud-detection skill in Anthropic's anthropics/healthcare repository are the CSVs and unzipped TXTs from which its reference tables are built. They stay on disk alongside `reference.duckdb`, the DuckDB database holding those tables, and the skill's `scripts/CLAUDE.md` says they are never deleted. Their role is to be the audit trail, and nothing depends on them.